# Self-test: where Claude thinking titles run

Background for these exercises: thinking titles are short status lines that the Messages API streams while Claude reasons. They are a beta feature, enabled by the header `thinking-display-titles-2026-12-01` together with `thinking.display` set to `"titles"` on a streaming request.

**Exercises**

1. Name the platforms that share the entry "Messages API, beta, All models."
2. A colleague plans to use Claude Mythos 5.1 on Amazon Bedrock's `bedrock-runtime` endpoint. Is it listed, and is there a warning?
3. Which Fable versions does `bedrock-runtime` list?
4. Sort the Opus versions listed for `bedrock-runtime` by whether they might refuse the header.
5. A HIPAA-enabled organization sends the header but sets `display` to `"omitted"`. What happens?

**Answers**

1. There are six: the Claude API, Amazon Bedrock, Claude Platform on AWS, Claude Models on Google Cloud (Anthropic managed), Claude Models on Google Cloud (Google managed), and Microsoft Foundry.
2. Claude Mythos 5.1 is listed as beta, alongside Claude Mythos 5.2. Neither has a header-rejection warning.
3. Claude Fable 5.2, Claude Fable 5.1 and Claude Fable 5, all in beta and all free of the warning.
4. Claude Opus 5.6, 5.5, 5, 4.8 and 4.7 have no warning. Claude Opus 4.6 and 4.5 might reject the header with a 400 error on this endpoint, in which case the request should omit it and use another display value.
5. The request returns a 400 error. Titles are not HIPAA eligible, and for a HIPAA-enabled organization the header itself causes the failure. Such an organization omits the header and uses a display value other than `"titles"`.